Family-tree charts are the main feature of a genealogy app, and its developer wrote a routine that begins by installing a drawing library. In a claude.ai chat it ran cleanly. Called from the app's backend through the Claude API, it stops at the install step.

The routine is an Agent Skill, a directory with a `SKILL.md` instruction file and optional scripts, and Skills run in a code execution environment whose limits differ by platform. On claude.ai, that environment can install npm and PyPI packages and pull from GitHub repositories. On the Claude API, it has no network access and cannot install packages at runtime, so the download cannot succeed there.

The developer should list every required package in `SKILL.md` and verify each one against the code execution tool documentation. A library that isn't available there can't be fetched during a Claude API run.